`client.Organization.Analytics.Summaries.List` lists an organization's analytics summaries in the Anthropic Go SDK. Its arguments are a `context.Context` and a query of type `anthropic.OrganizationAnalyticsSummaryListParams`. The method calls GET `/v1/organizations/analytics/summaries`. What comes back is a `*pagination.PageCursor[anthropic.AnalyticsSingleDayActivitySummary]`, meaning one page whose items are single-day activity summaries, along with an `error`.

```go
client.Organization.Analytics.Summaries.List(
	ctx context.Context,
	query anthropic.OrganizationAnalyticsSummaryListParams,
) (*pagination.PageCursor[anthropic.AnalyticsSingleDayActivitySummary], error)
```